Where does a fresh server password actually go? A furniture-rental company runs a delivery-scheduling agent on self-hosted Claude Managed Agents, on Kubernetes in production and Docker Compose in staging. Both still use the sample server API key, which blocks an upgrade from 0.17.0 or earlier.

The setting is `CMA_SERVER__API_KEY` on both platforms. Generate its value like this:

```bash
openssl rand -hex 32
```

On Kubernetes, put the result in the `cma-server-keys` Secret, which is called `cma-onprem-server` if the cluster's objects have the earlier names. Edit that single value and nothing else, because the encryption key lives in the same Secret.

On Docker Compose, an upgrade involves two `.env` files, one for the old release and one for the new. Write the key into both. Make the replacement while no session is running.